**`setup_anndata` not found in scvi-tools**

`setup_anndata` is the method that prepares data for a model in the scvi-tools 1.x API, where it is called on the model class. The scvi-tools environment setup reference in the bio-research plugin (GitHub repository anthropics/knowledge-work-plugins) lists "`setup_anndata` not found" as a known compatibility issue. It affects scvi-tools versions below 1.0, and the listed solution is to upgrade to 1.0 or later. In 1.x the call looks like this:

```python
scvi.model.SCVI.setup_anndata(adata, layer="counts", batch_key="batch")
```